`SessionThread.status` in Claude Managed Agents (beta) reports the state of one thread, the isolated event stream in which a single agent of a multiagent session works. It holds one of four values: `running`, `idle`, `rescheduling` or `terminated`. These per-thread values feed the session's own status, which is aggregated from them. If any thread is `running`, then `session.status` is `running` too, whatever the other threads report.